**Where to find Zoom Windows recording samples**

Sample code for local recording with Docker on the Zoom Meeting SDK for Windows is on GitHub at zoom/meetingsdk-windows-local-recording-container-sample, which is labeled meetingsdk-windows-local-recording-sample in the skill that links to it. Official samples for capturing raw data are in a separate Zoom repository, meetingsdk-windows-raw-recording-sample. These two repositories make up the sample list in zoom-meeting-sdk-windows, a skill of the partner-built Zoom plugin kept in Anthropic's knowledge-work-plugins repository.